**Substantiating what a launch says about itself**

A silent launch, an internal feature or a flag flip comes with no marketing, so there is nothing to substantiate and that part of a legal review is skipped automatically. When a release does make claims, the question is whether any of them need support, and the detailed work is handed to the marketing-claims-review skill. That handoff defines category 7, marketing claims, in the default launch review framework of Anthropic's Product Counsel plugin (product-legal).